An indie developer is building a trip-planning agent whose own tools, such as a fare lookup, run through the Anthropic SDK's tool runner. When an itinerary comes out wrong, she scrolls through terminal output to guess which tool call caused it. She prefers open-source software but is willing to compare.

OpenTelemetry tracing records each request as a trace made of spans, where a span is one step such as a tool use. Two partner platforms aimed at agent work can receive these traces: Langfuse, an open-source agent observability and evaluation platform, and LangSmith, an agent engineering platform. Langfuse matches her open-source preference.

Client tools run by the tool runner appear in SDK tracing and not in API tracing alone. So she installs the SDK, registers a tracer provider, and sends traces to her chosen platform over the OpenTelemetry Protocol (OTLP). SDK tracing requires no permission.